`enableFileOutput` is the method of the Zoom plugin's example class `ZoomSDKShareRendererDelegate` that turns on saving of raw screen share frames from the Zoom Meeting SDK for Windows. It opens a `std::ofstream` in `std::ios::binary` mode. Each frame is then written plane by plane: Y, then U, then V. The delegate closes the file through `disableFileOutput()`, called both in `onRendererBeDestroyed()` and in the destructor.

```cpp
m_outputFile.open(filename, std::ios::binary);
```